**How does Claude Opus 5.6 pricing stack up against the earlier Opus models?**

It falls into three groups. Against Claude Opus 5.5, the prices are the same. Against Claude Opus 5, Claude Opus 4.8 and Claude Opus 4.7, Claude Opus 5.6 costs less per token. Against Claude Opus 4.6, Claude Opus 4.5 and Claude Opus 4.1, it also costs less per token, with a caveat: the same text can take more tokens on Opus 5.6.

If you start from that third group, the per-token price alone won't predict your spend, because an identical prompt may be counted as more tokens. Compare both the rate and the token counts for your own text when you estimate the cost.